**Q: I turned on `agentProgressSummaries`, but some subagent summaries show up minutes late and a few never arrive. Did I misconfigure something?**

Probably not. Version 0.3.318 of the Claude Agent SDK for TypeScript changed the timing of these subagent progress summaries. While a subagent waits for a response on a likely-cold prompt cache, a summary can wait up to 5 minutes. If the subagent ends first, that summary is not sent at all. Your interface should therefore tolerate delayed and missing summaries.

One setting is worth ruling out. The environment variable `CLAUDE_CODE_DISABLE_AGENT_PROGRESS_SUMMARIES`, available since 0.3.318, turns off subagent progress summaries when set to `1`, even when `agentProgressSummaries` is `true`.